The `.file(...)` builder method of `FileUploadParams` accepts three argument types in the Anthropic Java SDK: a `java.nio.file.Path` such as the one `Paths.get(...)` returns, an `InputStream`, or a `byte[]`. Whichever form is given becomes the content uploaded to the Claude Files API by `client.files().upload(...)`. That call runs without a beta header on SDK 2.56.0 or later.

```java
FileUploadParams params = FileUploadParams.builder()
    .file(Paths.get("/path/to/doc.pdf"))  // or .file(InputStream) or .file(byte[])
    .build();
FileMetadata meta = client.files().upload(params);
```